**Would one working SDK demo be enough for the MCP Tasks and Events WG to meet its reference implementation goal?**

One would fall short. The Model Context Protocol (MCP) Tasks and Events Working Group sets the bar at reference implementations in at least two Tier-1 SDKs, and it lists that among its success criteria. The charter does not say which two SDKs these should be. In the group's scope, reference implementations are SDK components demonstrating server-initiated notifications and the handling of callbacks on the client side.